**A missing signature on paused thinking output**

Finding no signature on partly written thinking isn't an error when a Claude API request has `"resumption": {"type": "enabled"}` set. The signature arrives only once the block is finished, and a turn can pause before then. After the turn resumes and the block completes, the signature comes with it. This is the rule for incomplete `thinking` blocks in Resumable Messages, a beta feature that uses the `resumption-2026-10-08` header.